Slack Enterprise Grid adds a caveat to turning Claude Tag off by default. The steps, which an organization owner carries out alongside the Claude Tag API (beta, Claude Enterprise organizations only), might turn Claude off in an approved channel if that channel is shared across the Grid. To limit a Grid's shared channels, see "Limit Claude Tag to specific channels" in the Claude Tag documentation at https://claude.com/docs/claude-tag/admins/restrict-access#limit-claude-tag-to-specific-channels.